Suppose Claude reasons at length over a trivial request, or rushes a shallow reply to one that deserved care. Perhaps a conversation has just a few hard turns, or the model you call thinks only when asked to. Each of these is a reason to adjust adaptive thinking, the Claude Platform feature in which Claude decides per request whether and how long to think. Without evidence from your own tests of excess or missing reasoning, stay with the default, under which the request and the model's default effort level determine the amount.